**Q: Have Legacy ZDR on Claude Platform on AWS. How do I start using Enterprise Frontier Safeguards?**

Create a new workspace, and select **Enterprise Frontier Safeguards** while you are creating it. That is the route for anyone with Legacy ZDR (Zero Data Retention) on Claude Platform on AWS. The same instruction holds for Legacy ZDR on Claude Models on Google Cloud (Anthropic managed).

Enterprise Frontier Safeguards (EFS) is in beta. It provides ZDR for eligible organizations that use Claude's most capable models: Anthropic doesn't retain prompts and responses, and Sealed Safety Data is written to storage you own. On these two platforms, the workspace creation step is where you make the EFS selection.